**A weather tool calling unfamiliar hosts**

Kwame builds a hiking app and runs a local Model Context Protocol (MCP) server that wraps one weather API. Looking at his laptop's connections, he sees the server's process also contacting two hosts he does not recognize.

This is worth investigating. A server that wraps one API has a short, predictable set of destinations, so traffic anywhere else is a signal. The stakes come from how local servers run: a local MCP server process normally has unrestricted outbound network access, called egress, and that access turns any overcollection or compromise into data loss. Exfiltration needs an exit, and open egress provides one.

Kwame writes down the destinations each of his servers is expected to reach and compares real traffic against that list. For servers that need the network, he can restrict egress with an outbound-filtering firewall or an egress proxy.